Before declaring an MCP server's tool as a Claude Managed Agents (beta) custom tool, check its schema for two things: a reference keyword such as `$ref` in any location, and `oneOf`, `anyOf`, or `allOf` at the root. Either one causes rejection. Common MCP output such as `title` or `additionalProperties` can stay. The schema below fails because of its top-level `anyOf`. The field that enforces these keyword rules is `input_schema`.

```json
{
  "anyOf": [
    { "type": "object", "properties": { "order_id": { "type": "string" } } },
    { "type": "object", "properties": { "invoice_id": { "type": "string" } } }
  ]
}
```